When scaling a product on the Claude API makes token spend unsustainable, moving to a weaker model or cutting back AI use cases is not the defensible fix. Successful teams instead work on the architecture that surrounds their models, aiming for the Pareto frontier of intelligence and cost. This is the position taken in "Cost Optimization on the Claude API," a guide in the Claude Cookbook.